Outreach sent through a sending platform remains subject to that platform's unsubscribe rules, and a comparison of plans may promote the vendor's paid options. Both warnings appear on the Claude marketplace page for Deepline, the plugin that finds prospects, enriches work contacts and automates go-to-market workflows. The paid plans in question are Deepline's own.